# Catching typos after adding an MCP App

Adding an MCP App (interactive UI that an MCP server shows within a Claude conversation) to the JavaScript quickstart server means several edits to `server.mjs`: a new import, an HTML string, a changed tool registration and a new resource. To find typos in those edits, have Node.js parse the file. Empty output is the good result, because it means parsing succeeded. The command is `node` with the `--check` flag.

```bash
node --check server.mjs
```